**Requiring a deep Code Review pass**

Code Review runs at one of three levels, `quick`, `standard`, or `deep`, and a Claude Approvals rule can say which level's result it wants. The condition `"claude/code_review(level=deep) = pass"` reads a `claude/code_review` run whose `level` was set to `deep` and compares its answer with `pass`. The parentheses after the classifier's name are the general `(input=value)` form, which selects a run with that input. It works in Claude Approvals, a public beta for organizations on Team and Enterprise plans.